**`CreateDataAccessRequest` and `GetDataRequestsHistory`**

`CreateDataAccessRequest` is the operation ID of the Zoom Accounts API call that creates a data request, which can be an export or a deletion. `GetDataRequestsHistory` is the operation ID of the call that lists data request history. Both use one path and differ in HTTP method:

```http
POST /data_requests/requests
GET /data_requests/requests
```

The Zoom plugin's rest-api skill, in Anthropic's knowledge-work-plugins repository, records both under the Data Requests tag of its Accounts reference file.